Neither `tool_choice` type that forces a tool call, `tool` (a named tool) or `any` (a tool Claude picks), is accepted by these eight models in the Claude API:

- Claude Mythos 5.2 and Claude Mythos 5.1
- Claude Fable 5.2 and Claude Fable 5.1
- Claude Sonnet 5.6 and Claude Sonnet 5.5
- Claude Opus 5.6 and Claude Opus 5.5

Each returns a 400 error for both types, regardless of thinking settings. Requests to these models need an alternative to forced tool use, which starts from leaving `tool_choice` at `auto`.